An error handler in a robotics lab's Slack admin bot branches on the error code of each failed removal. It crashes on a `400` response that has no code to branch on, even though Claude was already turned off in that channel.

The Claude Tag API (beta, available only to Claude Enterprise organizations) returns `400` with no `error_code`, and removes nothing, in two cases. Either the target is a group direct message, which the bot should skip, or the channel has certain settings that an organization owner manages in claude.ai, such as a restricted runner pool. For the second case, the bot should ask an organization owner to remove the channel in claude.ai.

Toggling Claude won't help, since both cases apply whether Claude is on or off. They also apply to every organization. The handler needs its own branch for a missing `error_code`, separate from the `slack_channel_enabled` branch.